**Attributes that Claude Code telemetry includes without a toggle**

Some values reach Claude Code's OpenTelemetry metrics and events whenever Claude Code has them. A detected terminal, for example `tmux`, `cursor`, `vscode` or `iTerm.app`, is always reported as `terminal.type`. An email address is always reported, when available, as `user.email`: it comes from the user's sign-in, except in a cloud session, where the session's own credentials supply it. The organization's UUID, available when authenticated, is always reported as `organization.id`.